A React developer trying out claude.ai thinks about how little she could build if all her HTML, CSS and JS had to live in one file, and asks whether Claude can be given better tools. Anthropic reasoned the same way in its November 12, 2025 article "Improving frontend design through Skills." A human developer restricted to a single HTML/CSS/JS file could create only very basic frontends, so the authors hypothesized that Claude would generate more impressive frontend artifacts if instructed to use richer tooling. Artifacts are the interactive, editable content that Claude displays alongside the chat. That hypothesis led Anthropic to create the web-artifacts-builder skill. The skill relies on Claude's ability to use a computer, and it guides Claude to build artifacts with multiple files and modern web technologies like React, Tailwind CSS and shadcn/ui.